Someone on a game studio's audio team has been asked to check the synthetic voices for background characters with real listeners, but she has never designed a listening study and is unsure when one is even worth running.

The Woodstitch — Human TTS & Voice AI Evals plugin, listed in the Claude marketplace on claude.com, adds two things. The first is the set of Woodstitch MCP tools, which include `create_eval`, `start_eval`, `cancel_eval` and `delete_file`. The second is a skill that, according to the listing, "knows when and how to run a listening test." For a newcomer like her, the skill covers the judgment she lacks, namely the timing and method of a test, while the tools carry out the steps. The tests themselves have paid human listeners judge text-to-speech audio blind.